**Reading Claude Code managed settings configuration from a shell**

From a terminal, an administrator of a Claude Enterprise organization can check the Claude Code managed settings mode and RBAC Group order with one command. It needs an Admin API key at the organization level, scoped `read:claude_code_managed_settings` and passed as a bearer token, plus the mandatory beta header:

```bash
curl https://api.anthropic.com/v1/organizations/claude_code/managed_settings/configuration \
    -H 'anthropic-version: 2026-10-21' \
    -H 'anthropic-beta: ce-claude-code-managed-settings-2026-10-06' \
    -H "Authorization: Bearer $ANTHROPIC_API_KEY"
```

The command calls the Claude API's beta endpoint Get Claude Code Managed Settings Configuration.